**Is the "not eligible" retention status for agent memory only about session calls, or does it cover defining agents and environments too?**

It covers all three. The data handling status given for memory stores, the beta Claude Managed Agents feature for memory that survives across sessions, names these applicable endpoints:

- `/v1/agents`
- `/v1/sessions`
- `/v1/environments`

That status has two parts. For HIPAA, it is not eligible, and this holds for all Managed Agents sub-features. For zero data retention (ZDR), it is also not eligible, apart from self-hosted Managed Agents under Legacy ZDR. On the session side, remember that sessions are stateful resources whose transcripts persist until you delete them.